**Annotated listing: calling Claude Opus 5.6 from Java with a key that is not scoped to one workspace**

The listing below uses the Anthropic Java SDK. The API key is in the environment, and because it is not tied to a single workspace, the client also names the workspace in a header.

```java
import com.anthropic.client.AnthropicClient;
import com.anthropic.client.okhttp.AnthropicOkHttpClient;
import com.anthropic.models.messages.Message;
import com.anthropic.models.messages.MessageCreateParams;

AnthropicClient client = AnthropicOkHttpClient.builder()
    .fromEnv()                                          // (A)
    .putHeader("anthropic-workspace-id", "wrkspc_...")  // (B)
    .build();

MessageCreateParams params = MessageCreateParams.builder()
    .model("claude-opus-5-6")                           // (C)
    .maxTokens(16000L)                                  // (D)
    .addUserMessage("Name three rivers in Portugal.")   // (E)
    .build();

Message response = client.messages().create(params);    // (F)
response.content().stream()
    .flatMap(block -> block.text().stream())            // (G)
    .forEach(textBlock -> System.out.println(textBlock.text()));
```

**(A)** `fromEnv()` exists on the builder as well as on `AnthropicOkHttpClient` itself. Calling it here keeps the credentials in the environment while leaving room for further builder calls.

**(B)** `.putHeader(...)` takes the header name and its value. The name is `anthropic-workspace-id`, and the value is a workspace id, which has the form `wrkspc_...`. This line is here because the key is not scoped to one workspace.

**(C)** The model is chosen by its id.

**(D)** The token limit is written as a `long` literal, with a trailing `L`.

**(E)** This call adds the prompt as a user message, and `.build()` then finishes the parameters.

**(F)** The call returns a `Message` from `com.anthropic.models.messages`.

**(G)** The reply arrives as content blocks. The `flatMap` step passes along the text blocks, and `textBlock.text()` yields the words that get printed.